**No dedicated call creates or deletes a Claude Tag workspace**

Developers looking for a way to remove a Slack workspace through the beta Claude Tag API won't find one, because no endpoint does it. Creation is indirect as well. An owned workspace without a Claude Tag settings record gains one at Claude's first use there, or from code, the first time you set up one of its channels. The endpoint for the second route is Set Up Slack Channel. Only Claude Enterprise organizations can use the API.